**Finding connectors that are blocked from requests**

A Claude Enterprise organization can block particular connectors from member requests. Those blocks are readable through the beta Connectors API in the Admin API, with the `anthropic-beta: ce-connectors-2026-09-16` header, by organizations that don't have HIPAA readiness enabled. To look up one connector, use the block's `directory_connector.id` in `GET /v1/organizations/connector_request_blocks/{directory_connector_id}`. For the list of blocked connectors, call `GET /v1/organizations/connector_request_blocks`.